Out of 95 people surveyed, 62 said they had worked with AI tools for six months or more, and 63 said their use was daily. A group this experienced is useful for cataloging good practice, but it underrepresents the difficulties newer users have in checking AI outputs. Both self-reported counts come from Claude Academy participants who answered the survey module for Anthropic's Education Report of September 2026, "How people check Claude's work".